A digital agency builds chat assistants for several retail brands and wants each brand's workspace, members and machine identities written as code. An everyday sign-in served well for agents, but these objects sit at the level of the whole organization.

In the beta Anthropic Terraform provider on the Claude API, types such as `anthropic_workspace`, `anthropic_workspace_member` and `anthropic_service_account` are organization resources, and they require an organization-level credential. One way to get it at a terminal is this `ant` CLI login:

```bash
ant auth login --profile admin --scope org:admin --base-url https://api.anthropic.com
```

The command succeeds only for an organization admin, so someone with that role at the agency has to run it. It stores the credential in a profile called `admin` and makes that profile the active one.